Linking a new Slack workspace to Claude is done in claude.ai, and no API call replaces that step. An automation plan should therefore start with a Claude Tag setup that covers at least one Slack workspace or Enterprise Grid. Claude Tag is Claude answering mentions in Slack threads. Only with that connection in place does scripted work on settings and access begin, using the Claude Tag API, a beta that is available only to Claude Enterprise organizations.